Hoping to drop bulky tool output from a lightweight usage report, a developer at a travel company sets the size limit to zero and gets 400 Bad Request.

The Compliance API's local session messages endpoint (Claude Enterprise, sessions on users' machines) caps tool blocks with `tool_use_input_max_bytes` and `tool_result_max_bytes`. Both default to 10,000 bytes. `0` is rejected, so a small positive number suits this report. `-1` requests the server maximum of about 1 MiB for each string, and values above the maximum are clamped to it.

```bash
curl --fail-with-body -sS -G \
  "https://api.anthropic.com/v1/compliance/apps/sessions/local/$SESSION_ID/messages" \
  -H "x-api-key: $ANTHROPIC_COMPLIANCE_ACCESS_KEY" \
  -H "anthropic-version: 2026-10-21" \
  --data-urlencode "tool_use_input_max_bytes=500" \
  --data-urlencode "tool_result_max_bytes=500"
```

These parameters leave `text` blocks alone. Those are always capped at the same maximum of about 1 MiB, no parameter raises it, and a block at the bound carries `"truncated": true`.